Streaming refusal cleanup belongs to the app, not to the Claude API. In a streaming refusal, a safety classifier stops a response that is already underway, and the events delivered up to that point remain exactly as they were sent. The API has no way to retract words that a user can already see. Once the stream ends, the app reads the stop reason. If it is `"refusal"`, the app swaps the partial text for a message and removes the declined turn from the history.